**I thought the Claude API's limit on SCIM groups only blocked adding people. Can I still remove a user from one?**

No. For RBAC Groups provisioned by an identity provider, which have source type `"scim"`, membership cannot be modified via the Claude API. That restriction covers removing a User as well as adding one.

The removal call in the beta organization endpoints is:

```
DELETE /v1/organizations/rbac_groups/{rbac_group_id}/members/{user_id}
```

It removes a User from an RBAC Group, and the path carries two identifiers: `{rbac_group_id}` for the group and `{user_id}` for the User being removed. Deleting the group itself is a different request, `DELETE /v1/organizations/rbac_groups/{rbac_group_id}`.